Nkechi, a backend developer, wants her agent to find all Go source files in a project and see the most recent ones at the top. The `glob` tool of the `agent_toolset_20260401` toolset, in Anthropic's beta Managed Agents API, does this. It returns paths that match a doublestar glob pattern, a file-name pattern style that uses `**`, and orders them newest first.

The required input is `pattern`:

```json
{
  "pattern": "**/*.go"
}
```

Because results come back newest first, the files Nkechi cares about lead the list. One condition applies to how the pattern is written: absolute patterns are permitted only when the runner, which carries out the tool call, is configured to allow them. Without that configuration, the pattern has to be a relative one like the example above.